**Is a compaction rewrite mandatory for preserved thinking?**

Not necessarily. A scheme that loses thinking blocks on Claude models with preserved thinking, such as Claude Mythos 5.2, has a cost that can be measured before anyone redesigns it. The team runs its existing eval against the unmodified harness with failing blocks dropped, sees how scores and token usage move, and records the decision. If it then tries on-demand compaction through the `compact-2026-09-04` beta, that earlier run is the comparison baseline. The setting used is `drop_block`, placed only in the eval runner's configuration and kept out of production code.